**Submitting an MCP connector before its docs are live**

An author whose write-up isn't online yet can still go through review for Anthropic's connector directory by sharing the material privately with Anthropic. It does have to be available to everyone by the date the connector is published. Either a help-center article or a blog post is enough for this purpose. The item being satisfied here is the directory's public documentation requirement for MCP connectors.